An operations manager at an architecture practice has two requests for the administrator who runs Claude Desktop. Staff paste the same paragraph about house terminology into the app each morning, and she would like it set once for the whole firm. Separately, the network team wants the domain check for web fetches skipped.

Both requests map to managed configuration keys that Claude Desktop v1.37937.0 (2026-08-25) added. `organizationInstructions` is a `string` that holds organization instructions. `skipWebFetchPreflight` is a `boolean` that skips the WebFetch domain check. The administrator can deploy these MDM key names through a plist or the registry. In JSON configuration, whether a local file or bootstrap remote configuration, the names stay the same and both go under `workspace`:

```json
{
  "workspace": {
    "skipWebFetchPreflight": true,
    "organizationInstructions": "Say 'scheme' for a project and use metric units."
  }
}
```